A freight broker is moving its servers to a new domain. Lucas, the developer in charge, needs to see exactly which web addresses Anthropic currently delivers event notifications to, so that he can spot any still pointing at the old host.

The `url` attribute holds that address. In the Anthropic Terraform provider, now in public beta, the `anthropic_beta_organization_webhooks` data source returns webhook endpoints in `items`, and each item's `url` is the HTTPS URL that deliveries are sent to.

Its schema type is listed as `(String, Sensitive)`. Of the nine attributes on an item, `url` is the only one that carries the Sensitive marking. It is also read-only, so the data source reports the address but offers no way to edit it. Lucas can use each item's `id` and `name` to note which endpoints need attention.